# Ticket log: wrong `TUNNEL_ID` on a Docker Compose MCP tunnel

**Reported by Mei.** Our Claude Enterprise MCP tunnel runs on Docker Compose with a first host and one host added from it. Setup issues the server certificate. I found the wrong `TUNNEL_ID` in the added host's `.env`. Do I have to rerun setup?

**Reply from Omar.** That depends on the first host. If the added host alone is wrong, you skip both the stored-domain removal and the setup run. Correct `.env` on that host, store a connect token there because the ID is new, and copy the first host's certificate to that host only. The copy applies the change.

**Update from Mei.** An Owner read the values on the correct tunnel's page. The first host has the wrong ID too, although its domain is fine.

**Reply from Omar.** Then the shortcut is out. With a setup-issued certificate, a wrong ID on its own still means removing the stored domain and running setup. A valid setup token matters only if you got one for the correct tunnel. After you edit the first host's `.env` and get any credentials that the correct tunnel needs, work from the deployment directory in this order:

1. On the first host, run `sudo rm data/tunnel-domain`.
2. Run setup immediately.
3. Apply the change on the first host.
4. On the added host, correct `.env` and store a connect token for the new ID.
5. Copy the new certificate to the added host, which applies the change there.

If this is a research preview tunnel, confirm that you're on release 3.0.0 or later first.

**Closing note from Mei.** All five steps are done. I tested the tunnel with a tool call and will revoke the unused credentials next.